A contractor building a dashboard for a construction firm notices that skills late in the alphabet never appear in it. His script makes one request and stores whatever comes back.

The Claude API's Get Skill Usage endpoint, `GET /v1/organizations/analytics/skills`, sorts results by skill name and uses cursor-based pagination, so a single response may hold only part of the list. The top-level `next_page` field, beside `data`, shows whether more remains. It is an opaque cursor for the next page of results, or null when there are no more results.

His script should keep fetching pages until `next_page` is null, treating the cursor as a value to hand back unchanged, with nothing to parse or construct. Grouped requests paginate the same way. The endpoint is available to organizations on a Claude Enterprise plan and requires an API key with the `read:analytics` scope.